# Worked Example: A Failing Webhook and the Zoom Plugin

A developer has a Zoom integration whose webhook signature check passes on a local machine and breaks in production. The Zoom plugin for Claude, kept at `partner-built/zoom-plugin` in the anthropics/knowledge-work-plugins repository, uses this case as its debugging example.

**Choosing the command.** Two names in the plugin mention debugging: `/debug-zoom` and `debug-zoom-integration`. The developer should type the first. The second is an internal routing skill, one of several automatic routing helpers that include `plan-zoom-product`, `plan-zoom-integration`, `choose-zoom-approach` and `design-mcp-workflow`. The plugin's README states that those helpers have been kept but are no longer part of the public slash-command surface.

**Describing the failure.** The symptom goes directly after the command:

```text
/debug-zoom My Zoom webhook signature verification fails in production but not locally
```

The purpose of `/debug-zoom` is triage. It takes a broken Zoom integration and isolates the layer that is failing.

**Knowing the related setup workflows.** Event delivery has two workflows of its own. Signature verification is one of three things that `/setup-zoom-webhooks` sets up, along with webhook subscriptions and handlers, so that command covers the piece that broke in this example. The alternative is `/setup-zoom-websockets`, which sets up Zoom WebSocket event delivery. The README attaches a condition to it: it is for cases where WebSocket delivery fits better than webhooks.